Whenever a request fails, the step that a facilities-maintenance dashboard records around it is never closed. The developer had put the closing line right after the call to Claude, so a thrown error skips it.

The TypeScript pattern for wrapping an Anthropic SDK call in an OpenTelemetry span (a timed record of one operation) avoids this. Get a tracer with `trace.getTracer`, open the span with `startActiveSpan`, make the SDK call inside the callback's `try` block, and call `span.end()` in `finally`. The example sends a user message to an existing session through the beta method `client.beta.sessions.events.send`.

```typescript
import { trace } from "@opentelemetry/api";

const tracer = trace.getTracer("my-service");

await tracer.startActiveSpan("summarize_issues", async (span) => {
  try {
    await client.beta.sessions.events.send(session.id, {
      events: [{ type: "user.message", content: [{ type: "text", text: "Summarize the open issues" }] }],
    });
  } finally {
    span.end();
  }
});
```

The "summarize_issues" span contains the SDK span, which contains the API span.